An instructor at a coding bootcamp is preparing a one-page handout for a week on online payments. Her students will use Claude with the PayPal plugin from the claude.com plugin marketplace, and she wants a full list of the shortcuts they can type.

The PayPal plugin for Claude includes five slash commands, meaning commands whose names begin with a slash:

```
/doctor
/explain-error
/sandbox
/setup
/test-accounts
```

On the handout she gives each a line. `/setup` configures the plugin, verifying credentials, testing the MCP server connection and showing the active environment. `/sandbox` shows sandbox setup, credentials and developer dashboard resources. `/test-accounts` shows sandbox test accounts and scenario-specific testing tips. `/explain-error` explains a PayPal API error code or message and provides actionable solutions. `/doctor` diagnoses integration issues by scanning the codebase, environment and API usage patterns, then offers targeted fixes.